Handing an assistant the reporting database makes a board game retailer's developer nervous, since a runaway query or an accidental write could ruin the afternoon. Still, the sales lead keeps asking how this quarter is tracking against the same one last year.

The merchant agent in Claude for commerce, an open-source reference blueprint, is designed to explain business performance: why a metric moved, which segment drove the movement, and pace against a comparable period. For this work it can use an analysis delegate, an optional component with two constraints. Its queries are read-only, and they run under a time and size budget.

To see the arrangement working, the developer can run the blueprint's retail example. Its merchant portal, built on fictional data, runs the analysis delegate over a SQL view.